Helen owns her consultancy's Claude Team plan and has a GitLab access token in hand. She wants proof that it works before building anything on it.

Syncing a plugin marketplace (an organization's plugin collection on Team and Enterprise plans) from GitLab is in beta and begins with a GitLab configuration, added by an Owner or Primary Owner. Helen finds GitLab and clicks "Connect," or "Add instance" if the organization already has one. She enters a display name, the hostname (`gitlab.com` or, say, `gitlab.example.com`), the token, and the CA certificate for a self-managed instance with a private CA. Clicking "Add configuration" runs a connection test immediately; "Test connection" in the configuration's menu repeats it. Optionally, she enters `platform/claude-plugins` under Project path and clicks "Test sync access" to confirm the token reads that project.

The hostname can't be edited later. If it changes, she deletes the configuration and adds another.